**Two things an AWS spend report must plan around**

Workspaces spread over three AWS regions require three calls, since a regional endpoint reports only on its own region's workspaces. A breakdown by Claude Managed Agents dimension (`agent_id`, `environment_id`, `deployment_id`, `session_id`) reveals nothing, because those fields are always `null`, as are `user_profile_id`, `claude_tag_category` and `claude_tag_user_id`. Both limits apply to the usage and cost endpoints of the beta Usage and Cost Analytics API when it's called on Claude Platform on AWS.